# Code review: a Go CLI's Claude Code plugin hint

A pull request to a Go command-line tool adds a `<claude-code-hint />` tag, the stderr line that asks Claude Code to recommend a plugin from an official Anthropic marketplace. The submitted version:

```go
if os.Getenv("CLAUDECODE") != "" {
    fmt.Fprintln(os.Stderr,
        `deploy finished <claude-code-hint type="plugin" value="example-cli" />`)
}
```

**Comment 1: the tag shares its line.** Claude Code ignores a tag that is embedded mid-line. Print the status text separately and give the tag a line of its own.

**Comment 2: `v` is missing.** All three attributes are required. `v` is the protocol version, and `1` is its only supported value. `type` is the hint kind, and `plugin` is its only supported value, so that attribute is correct.

**Comment 3: `value` lacks the marketplace.** The identifier takes the form `name@marketplace`.

**Comment 4: quoting is fine.** Values can be double-quoted or left unquoted, though an unquoted value cannot contain whitespace. The Go raw string avoids escaping the quotes.

The corrected code, where `example-cli` stands for the plugin's name in the official marketplace:

```go
if os.Getenv("CLAUDECODE") != "" {
    fmt.Fprintln(os.Stderr,
        `<claude-code-hint v="1" type="plugin" value="example-cli@claude-plugins-official" />`)
}
```

**Comment 5, not blocking: know what the gate covers.** All Claude Code versions set `CLAUDECODE=1` for Bash tool, PowerShell tool and hook commands, so this check reaches the most users. IDE extensions also set the variable in their integrated terminals, which means someone running the tool by hand in such a terminal will trigger the tag too.